After a morning spent on one client, an associate at a small firm needs the afternoon's work to draw on a different client's file. The matter-workspace skill in Anthropic's claude-for-legal product-legal plugin keeps each engagement, called a matter, in its own folder. With matter workspaces enabled, he changes the active one by its slug, the matter's short name:

```
/product-legal:matter-workspace switch zenith-renewal
```

The skill gives Claude three steps. It first confirms that `matters/<slug>/matter.md` exists, and offers `/product-legal:matter-workspace new <slug>` if it doesn't. It then edits the `Active matter:` line in the practice-level CLAUDE.md, the plugin's practice profile, to read `Active matter: <slug>`. That line is the single source of truth, with no separate state file. Finally it shows the matter.md summary so that the associate can confirm he is on the right matter.